Under GDPR, data that has only been pseudonymized remains personal data. That point matters when someone calls a data set anonymized and expects the processing activity to be cleared, since the way the data was treated has to be asked about first. It is stated as one of the edge-case rules in `use-case-triage`, the skill in Anthropic's privacy-legal plugin (claude-for-legal repository) that determines whether an activity needs a Privacy Impact Assessment.